**I supervise a clinic and like to know what a tool does before my students touch it. What steps does the `research-start` skill have Claude follow?**

In Anthropic's legal-clinic plugin (repository anthropics/claude-for-legal), the `research-start` skill first tells Claude to load the clinic's jurisdiction, meaning the state, and its practice areas from this file:

```
~/.claude/plugins/config/claude-for-legal/legal-clinic/CLAUDE.md
```

Claude is then told to frame the issue specifically and build the roadmap, which holds unverified statutory starting points, case law areas, secondary sources and search terms. If the student has uploaded existing research, the skill calls for synthesizing it and identifying its gaps. The result is output under a prominent "leads not authorities" header, since everything in it is a starting point that the student verifies.